`pack-writer` is the Write-holder in the Meeting Prep Agent managed-agent template in Anthropic's anthropics/financial-services repository, meaning the tier that holds the `Write` tool. Its full tool set is `Read`, `Write` and `Edit`, and it has no connectors. It produces the briefing file `./out/briefing-<client>.pptx` and never opens client-provided content directly.